**Q: Didn't Anthropic have to retrain Claude 2.1 to fix its low needle-in-a-haystack score?**

No, the improvement Anthropic reported in December 2023 came from a prompt change. The needle-in-a-haystack evaluation asked Claude 2.1 to recall one sentence embedded in a long document. When Anthropic ran the same evaluation internally, it added a single sentence to the start of Claude's response:

```
Here is the most relevant sentence in the context:
```

That addition raised Claude 2.1's score from 27% to 98% on the original evaluation. Anthropic described the result as near complete fidelity throughout Claude 2.1's 200K context window.